An intern on a stargazing app asks why the requests behind the telescope-advice agent's memory cleanup carry labels that end in dates. He suspects they are leftovers from debugging and offers to strip them out.

They should stay. Those labels are beta headers, which on the Claude API give access to experimental features and new model capabilities before they become part of the standard API. The memory cleanup is a dream, a Claude Managed Agents job that reads a memory store and past sessions and writes a reorganized store. Dreams are in research preview, with two beta headers listed as required:

* `managed-agents-2026-04-01`
* `dreaming-2026-04-21`

Dream endpoints require the second one, and the first does not grant access to dreams on its own. Session calls use the first. Memory store calls use a separate header, `agent-memory-2026-07-22`.